**Headers and timeout for the Claude for Government Analytics API**

The Analytics API expects the admin API key in the `x-api-key` header. While the API is in beta, every request must also carry `anthropic-beta: analytics-usage-cost-2026-08-24`. This request returns token usage for each model:

```http
GET https://<claude-for-government-host>/gateway-api/v1/organizations/analytics/usage?starting_at=2026-10-31T00:00:00Z&ending_at=2026-11-07T00:00:00Z&group_by[]=model
x-api-key: <your-admin-api-key>
anthropic-beta: analytics-usage-cost-2026-08-24
```

Give the client a timeout of at least 60 seconds, since a response can take close to a minute.